**Q: I'm getting a big gap under my section titles in docx-js. How does the S&P Global tear-sheet skill draw the line under each heading?**

The `tear-sheet` skill in the S&P Global plugin (anthropics/financial-services) renders the thin #CCCCCC rule as a bottom border on the header paragraph itself:

```javascript
paragraph.borders.bottom = { style: BorderStyle.SINGLE, size: 1, color: "CCCCCC" }
```

It forbids inserting a separate paragraph for the rule and forbids `thematicBreak`. A separate paragraph adds its own before and after spacing, which causes excessive whitespace below section titles. The prescribed spacing is 12pt before the header paragraph, 0pt after it so the rule sits tight against the text, and 4pt before the next content element.